**How to cache a system prompt with the Claude Python SDK**

These steps turn on Claude API prompt caching for an app that sends the same instructions and returns policy with every question.

1. Separate the fixed text from the changing text. Instructions and the policy go first, and the customer's question goes last.
2. Write `system` as a list of text blocks.
3. Add `"cache_control": {"type": "ephemeral"}` to the last block you want cached. Keep the `type` field: it is required, even though `ephemeral` is the only cache type. The API caches everything from the start of the request through this block, and that text is called the prefix.
4. Put the question in `messages`, which comes after the marker.

```python
response = client.messages.create(
    model="claude-opus-5-5",
    max_tokens=4096,
    system=[
        {"type": "text", "text": "You answer questions about returns."},
        {
            "type": "text",
            "text": POLICY,  # the full returns policy
            "cache_control": {"type": "ephemeral"},  # cache up to here
        },
    ],
    messages=[
        {"role": "user", "content": "Can I return opened headphones?"}
    ],
)
print(response.usage)
```

5. Send two questions in a row and compare the `usage` field of the two replies. Example numbers:

| Field in `usage` | First question | Second question |
|---|---|---|
| `cache_creation_input_tokens` | 3,010 | 0 |
| `cache_read_input_tokens` | 0 | 3,010 |
| `input_tokens` | 9 | 12 |

The first row counts tokens written to the cache and the second counts tokens read from it. The third row is small because `input_tokens` counts only what comes after the marker, which here is the customer's question. A write on the first request followed by reads on later ones confirms that caching is working.